**"Delete leftover volumes", the final reinstall step**

"Delete leftover volumes" ends a reinstall of the self-hosted Claude Managed Agents sandbox chart. It targets `workspace-<sandbox-name>` volumes left by sandboxes that were deleted before the owner references were updated. Compare two listings:

```bash
kubectl -n cma get pvc
kubectl -n cma get sandboxes
```

A volume qualifies for deletion only when its sandbox is missing from the second listing. Check each name carefully, because deleting a volume permanently deletes its files.